Which Claude Code settings profile goes with which user group after an assignment change, and in what order, can be read from the Claude Compliance API record of that change. Every entry pairs a group's `rbac_group_...` ID in `group_id` with a profile's `cmsp_...` ID in `profile_id`, and the entries appear in rank order. They form the optional `ranked` array of `org_claude_code_managed_settings_assignments_updated`:

```json
{
  "ranked": [
    { "group_id": "rbac_group_...", "profile_id": "cmsp_..." }
  ]
}
```